"Twenty-five dollars, no more," the owner of a food-truck route planner told his contractor before an agent started reorganizing the codebase. The contractor's draft request has `25.00` typed as a plain number, and she wants to check it before sending.

The draft needs correcting. For a session budget in Claude Managed Agents (beta header `managed-agents-2026-04-01`), `max_list_cost.amount` is expressed in minor units, meaning cents, and travels as an integer string. Twenty-five dollars is 2,500 cents, so the value is `"2500"`: in quotes and with no decimal point. In the raw HTTP body of `POST /v1/sessions`:

```json
{
  "agent": { "type": "agent", "id": "agent_abc123" },
  "environment_id": "env_abc123",
  "async_tools": { "type": "enabled" },
  "budget": {
    "type": "limit",
    "max_list_cost": { "amount": "2500", "currency": "USD" }
  }
}
```

The result is a hard $25.00 cap, list-priced and in USD only. It has to be in this creation request, because a budget can't be added to a session later.